# Review comments on a Claude API tool configuration change

A developer submitted new property sets for three tools in a reporting agent built on the Claude API. Only the optional properties of each definition are shown.

**1. A user-defined archive tool**

```json
"defer_loading": true,
"cache_control": { "type": "ephemeral" }
```

*Reviewer:* Change requested. One tool cannot hold both properties. I assume the breakpoint was added to protect the prompt cache, but deferral already preserves it: tool search can bring in a deferred tool partway through a conversation and the existing cache entry remains valid. Move `cache_control` to a tool that is not deferred.

**2. A user-defined metrics tool**

```json
"strict": true,
"allowed_callers": ["code_execution_20260521"]
```

*Reviewer:* Change requested. A user-defined tool with `strict: true` may not list a code execution caller. The metrics tool is meant for code in the sandbox, so remove `strict`. The caller string itself is fine even though the request declares `code_execution_20260120`, because the API treats `"code_execution_20260120"` and `"code_execution_20260521"` as interchangeable in this array. Response blocks will report the caller as `code_execution_20260120` in either case. Items 1 and 2 are the only two exceptions to the rule that tool properties can be combined.

**3. The wait tool, `wait_20261101`**

```json
"defer_loading": true
```

*Reviewer:* Change requested. This produces a 400 error. Of the optional properties, the wait tool accepts `cache_control` and nothing else, so `strict`, `allowed_callers`, `input_examples` and `eager_input_streaming` would fail the same way. Delete the line.